The craft brewery's only developer took the hands-off route when linking Claude to the keg-tracking server: the setup step created the certificates for him. His manager now wants to know what certificate work is left on the yearly plan.

This is a Claude Enterprise MCP tunnel on the setup token certificate option, and it leaves two certificate tasks.

The first concerns the certificate authority (CA), which signs the server certificate. Its expiry date is on the tunnel's page in claude.ai, and he replaces the CA that setup created before that date.

The second concerns the server certificate. Its date is found in his install of the tunnel stack, and the task is to check that renewal runs. A daily renewal signs a new certificate once 30 days or less remain, but it doesn't check the CA's expiry date.

The connect token needs replacing before its own date too, as under every option.